A 400 error on a later turn of a Claude Fable 5.2 conversation can trace back to something the client did to the history. Perhaps it shortened old turns through its own compaction, rewrote a past message, or regenerated the `tools` or `system` value. Each of these leaves the subsequent thinking blocks invalid, and sending such a block back is what the API rejects. To have the API discard the block instead of failing, set `prefix_mismatch_behavior` to `"drop_block"`. Treat that as a stopgap while fixing the edits, because dropping blocks can raise output tokens.